The Atlan plugin for Claude Code, which connects Claude Code to a user's Atlan data catalog, is powered by the Atlan MCP server. That server supplies the tools the plugin uses to discover, explore, govern and manage data assets. Authentication is handled with OAuth 2.1, which the plugin's marketplace listing describes as secure, and the user needs no API keys to connect.